**Endpoint URL changes and stored header values in Inference hooks**

The **Endpoint URL** in Claude Enterprise Inference hooks is the address of the AI security server that returns allow or deny verdicts. Changing it has a side effect on the custom request headers, the static headers sent with every verdict request: all of their stored values are cleared. The clearing ensures that credentials are never sent to a new destination. After a URL change, re-enter the header values.